**Q: We heard that somebody reported one of our Claude projects. Can I figure out from the activity log which project it was?**

Yes. Query the Claude Compliance API at `GET /v1/compliance/activities` and look for the type `claude_project_reported`. An activity of that type means a Claude project was reported, and its `claude_project_id` field holds the project's tagged ID, a string in the form "claude_proj_01HX...". The record also includes an `actor`. You can narrow the feed to reports alone:

```
GET /v1/compliance/activities?activity_types[]=claude_project_reported
```

The feed is paginated, and a page may hold fewer than `limit` activities even when more exist, so keep requesting pages until `has_more` is `false`.